**The MCP Apps quickstart ("Add an interactive UI to your MCP server")**

Claude's MCP Apps quickstart picks up where "Build your first MCP server for Claude" ends. It takes that tutorial's `roll_dice` tool and gives it an MCP App, which is interactive UI that an MCP server renders inside a Claude conversation. The new view draws each die and includes a **Roll again** button. All of the work happens in the same JavaScript file, `server.mjs`, which grows by about 50 lines, and no build tooling is involved. It is meant for developers who finished the first tutorial and have its server on their machine.